**Decision Guide: Choosing a Claude Tool for Month-End Work**

Anthropic's guide "Claude for the financial industry" mentions the month-end close as an example for two different products. The right choice depends on who runs the work and where.

**If an analyst will run the project from a desktop, use Claude Cowork.** Cowork is a desktop application in which Claude works across local files and connected apps to complete multi-step projects. It can read and write local documents and call connected services such as Google Drive, Gmail, Box and Asana. Anthropic lists reconciling a month-end close among the projects it suits, along with building a pitch book and preparing a board packet.

**If a platform or engineering team wants a hosted agent, use Claude Managed Agents.** This is Anthropic's suite of composable APIs for building and deploying cloud-hosted agents on the Claude Platform. The firm builds the agent, and Anthropic operates it as a cloud service that includes long-running sessions, scoped permissions, managed credential vaults and full execution tracing. Anthropic says financial services firms use it to run agents programmatically, and its example is a Valuation Reviewer agent handling month-end reconciliation across a multi-hour close.

**If the task follows a standard format, consider a skill.** Skills are reusable, encoded workflows of instructions, templates and optional scripts that teach Claude to complete a specific task repeatably. Anthropic describes them as especially valuable in heavily regulated industries like financial services and insurance, where consistency matters. Two examples show the pattern: a credit memo skill captures a firm's template, required disclosures and formatting, and a KYC (know-your-customer) skill captures the onboarding checks the compliance team runs on every new client.